**Which end of the list is the newest when I pull memory versions in Python? And can I narrow it down?**

The newest version comes first. In Claude Managed Agents (beta), every change to a memory creates an immutable memory version, and `memory_versions.list` returns a memory store's history from latest to oldest. Pass `memory_id` to restrict the results to a single memory. Each entry carries an `id` and an `operation`. With the Python SDK, where `client` is your API client, `store` the memory store and `mem` the memory:

```python
versions = client.beta.memory_stores.memory_versions.list(
    store.id,
    memory_id=mem.id,
)
for version in versions:
    print(f"{version.id}: {version.operation}")
```

Don't count on the history reaching back forever. Past versions might be deleted after 30 days, though a live memory's recent versions are always kept.